Amara's in-chat photo gallery for a real estate agency needs listing pictures from the agency's image host. She also dislikes the outer frame that surrounds the gallery on phones.

Both matters are controlled by `_meta.ui.*` keys on the resource, the registration in an MCP app (an MCP server with interactive widgets) that serves the widget's HTML. Anthropic's `build-mcp-app` skill lists two such keys for the Claude host.

The first, `prefersBorder: false`, drops the host's outer card border on mobile. The second, `csp.{connectDomains, resourceDomains, baseUriDomains}`, declares the external origins that the widget uses. The default is block-all, so Amara's image host has to be declared under `csp` before her gallery can use it. The skill adds a warning about a related setting: `frameDomains` is currently restricted in Claude. Neither key belongs on the tool, which carries `resourceUri` and `visibility` instead.